**Yesterday's run: tokens or cost?**

To see what a finished workflow run consumed in Claude Managed Agents (beta), list the session's threads. A workflow run executes a program that the agent wrote, and its archived threads stay in the list under the status `terminated`. One option is adding up their token counts. The other yields a cost figure, but it excludes session runtime and accumulates numbers that were each rounded on their own. That second option sums the threads' `list_cost` (`listCost` in Java and PHP, `ListCost` in C# and Go).